**Q: A customer left us a harsh review and hasn't ordered since. They never spent much. Should they even be on my radar?**

Under the review-reputation skill in Anthropic's Small Business plugin, they belong at the top of the list. The skill treats that pairing, a negative review followed by a stop in orders, as the strongest sign of churn (customers leaving). Quiet customers are otherwise ranked by past value, but Claude is told to flag this group first regardless of what they spent. The skill's reasoning is that these people told the business exactly what was wrong and then left anyway. Because the fix is already known, it considers them the most winnable customers on the list.